# The Amass Connector: A Cross-Linked Life Sciences Layer for Claude

The Amass Connector is a life sciences intelligence connector listed in the Claude marketplace. It brings publications, clinical trials, drugs, genes, regulatory approvals and patents together in one cross-linked connector, and Amass describes it as "the biomedical intelligence layer for AI."

Scale is the first claim in the listing. Through this single connector, the listing says, Claude can search and reason across 60M+ cross-linked life science records. Those records span peer-reviewed publications, conferences, clinical trials, drugs, genes, regulatory approvals and patents.

Structure is the second claim. Amass contrasts its approach with searching individual databases. In its account, the connector gives Claude a unified biomedical knowledge layer in which entities are linked across sources. Amass says this linking enables richer retrieval, evidence synthesis and scientific reasoning, with full source attribution.

The data is divided into six collections that Amass calls "Cores," each covering one kind of record:

1. **BioMedCore**, for publications and conference abstracts
2. **TrialCore**, for clinical trials
3. **DrugCore**, for drugs and molecules
4. **RegulatoryCore**, for FDA and EMA approvals
5. **GeneCore**, for human genes
6. **PatentCore**, for life science patents

Of the six, PatentCore is the one marked as being in Preview. The Cores separate records by type, while the cross-links that Amass describes join entities such as drugs, trials and publications across those types.